`user.tool_result` and `user.custom_tool_result` have similar names but different jobs in Claude Managed Agents (beta). The first delivers `agent_toolset` results and is used only in sessions with a `self_hosted` environment, where your integration is responsible for providing them. The SDK helpers and the CLI send those results automatically. The second is the reply to an `agent.custom_tool_use` event, meaning a call to one of your own custom tools.